**429 errors and quota problems on Agent Platform**

A 429 error in Claude Code on Google Cloud's Agent Platform (formerly Vertex AI) has two suggested responses. On a regional endpoint, confirm that the selected region supports the primary model and also the small/fast model, which handles background tasks such as session title generation. You can also consider the global endpoint for better availability:

```bash
export CLOUD_ML_REGION=global
```

Quota issues are handled in the Google Cloud Console, where you view current quotas or request an increase.